**Q: Whose credentials does Claude use for oncall work in Slack, and what happens when it can't get at the data?**

In the claude-tag-oncall plugin, Claude's tool access comes from agent connectors. These are credentials that an admin configures and that Claude itself holds and uses directly. A workspace admin sets them up once, under Claude's own identity, so they work in every channel and every session. When no agent connector reaches the data an investigation needs, the plugin has Claude turn to the people in the thread and ask for a paste, an export, or a link pinned to the time window in question. That request is made once per audience. The full order of access is stated in the `incident-investigate` skill, under "Before you start" step 3.